**Q: As the IT lead, can I tell afterward which actions Claude took in Microsoft 365? And does anything stop it from blasting out huge volumes of email?**

The Microsoft 365 connector's write tools have built-in safeguards for both concerns, though attribution is partial. Emails that Claude sends include an attribution header identifying them as agent-initiated. File writes, calendar writes, and Teams messages aren't currently tagged, so you can't rely on such a tag to spot an updated SharePoint file, a new calendar event, or a channel post made by Claude.

For volume, rate limits apply per user, and they cover writes, sends, and recipients.